Before approving a voice kiosk project, engineering lead Anneke wants a reference figure for how long a visitor might wait between asking a question and hearing the first sound of the answer.

The Claude Cookbook notebook "Low latency voice assistant with ElevenLabs" (published November 24, 2025) measured part of that wait. Its Python code streamed a reply from `claude-haiku-5-5` at low effort and sent it to ElevenLabs' `eleven_turbo_v2_5` text-to-speech model one sentence at a time. In the sample run, with the input "Hello, Claude.", the time to first audio was 1.48 seconds.

```python
sentence_streaming_time_to_first_audio = first_audio_time - start_time
```

`start_time` was recorded just before the Claude request, and `first_audio_time` when the first audio chunk arrived. The figure therefore covers Claude and speech synthesis, not transcription. It comes from a single run, and Anneke's team can record the same two timestamps in their own setup.